**I like tight loops: try something, see it, tweak it. Which way of running Claude Code responds faster, and can I stop it if it heads somewhere wrong?**

A local Claude Code session, in Claude Desktop, your terminal, or your IDE, has lower latency than a cloud session, so pick it when you need results quickly and want to iterate rapidly. You see Claude's work in real time, and if something goes wrong early you can halt it or point it in a new direction. Cloud sessions, which run on cloud infrastructure with your GitHub repositories, are aimed at asynchronous work: you assign a larger task, Claude proceeds independently, and you return later to review it.